**Q: Go backend here. Which field on a user profile tells me Anthropic's EFS verdict, and what values can I get?**

Read `Programs.Efs.Status`. C# uses the same name, and the API field is `programs.efs.status`. It reports the Enterprise Frontier Safeguards (EFS) decision for that profile:

| Value | Meaning |
| --- | --- |
| `pending` | Anthropic hasn't decided. |
| `active` | The customer is approved. |
| `rejected` | Approval was declined or withdrawn. |

Two details matter for your branching. After `active`, continue only once the `storage` and `human_review_exemption` features are `active` as well. After `rejected`, skip any retry logic that marks the profile again, because a second mark doesn't change the result; treat that customer as one without EFS.